An administrator of a Claude Enterprise organization who wants to know which members asked for a particular connector from the connector directory can get that list from the Claude API. Results arrive newest first, and each entry stands for a single request. The call is `GET /v1/organizations/connector_requests/{directory_connector_id}/requesters`, named List Connector Request Requesters. It is part of the beta Connectors API, which is closed to Claude Platform (Claude Console) organizations and to any organization with HIPAA readiness turned on.